Feedback and Update are the fifth and sixth of seven stages in the template lifecycle of the legal-response skill, part of Anthropic's Legal Productivity Plugin. Feedback means tracking when templates are modified during use, so that improvement opportunities can be identified. Update means revising templates when laws, policies or best practices change. The two stages come after Use, where responses are generated from the template, and before Retirement.